**Briefing: the template schemas for mock connectors in launch-your-agent**

The mock-connectors reference of Anthropic's launch-your-agent skill for Claude Code supplies JSON schemas for typical endpoints. A mock connector is a visible stand-in for a service that an agent on Claude Managed Agents can't reach yet. Each schema can serve as the shape of a payload written to the outbox folder, as the `input_schema` of a mock `custom` tool, or as both. The templates are trimmed to the fields that matter, and the skill expects them to be extended to fit the founder's real system.

- **`slack.post_message`** requires `channel` and `text`. An optional `thread_ts` names a thread to reply in.
- **`email.create_draft` / `email.send`** requires `to`, `subject` and `body_markdown`. The optional fields are `cc` and `attachments`, which are paths under `/mnt/session/outputs/`.
- **`issue.create`** covers Linear, Jira and GitHub Issues. It requires `title` and `description_markdown`, and its `priority` takes `urgent`, `high`, `medium` or `low`.
- **`webhook.post`** targets the founder's own backend and requires `url` and `json_body`. Its `method` is `POST`, `PUT` or `PATCH`, with `POST` as the default.
- **`calendar.create_event`** requires `title`, `start_iso` and `end_iso`. The template describes `start_iso` as "ISO 8601 with timezone."
- **`crm.create_note`** requires `entity` and `note_markdown`.
- **`broker.place_order`** requires `ticker`, `side` (`buy` or `sell`), `quantity` and `order_type` (`market` or `limit`). It also accepts `limit_price` and `time_in_force`, which is `day` or `gtc` and defaults to `day`.

The brokerage template carries a restriction. The skill labels it "mock / paper only" and says that real execution is always a gated later version.